The agent in a Claude Managed Agents (beta) session may get back a tool result flagged with `is_error` set to `true` and reading `Permission to use {tool_name} has been denied.`, after which the session carries on running. Nothing your client sends can overturn that refusal. It is what happens when the server evaluates a call as high-risk and denies it under the permission policy named `auto`.